A two-person search team receives more broker emails than it can study. One of them spent a whole afternoon on a company that a short look would have ruled out, and they want to know how much effort a first look deserves.

Anthropic's `deal-screening` skill, part of the private-equity plugin in the anthropics/financial-services repository, takes a clear position. Its first important note reads: "Speed matters — screening should take minutes, not hours".

The skill's design fits that pace. It exists to triage inbound materials and to help decide whether to take a first call. The company description it asks for is 1-2 sentences, the bull and bear cases are 2-3 bullets each, and the final memo is one page. When a deal needs more work, one of the available verdicts is Further Diligence.